Every Monday, a bike-share operator wants an agent to take the rebalancing code, feed it last week's trip export, and return both a patch and a summary chart. The sandboxes run on Kubernetes under self-hosted Claude Managed Agents, and the developer needs a route for each of those four items.

No API serves the agent's working directory, `/workspace`, but Kubernetes and Docker Compose deployments offer two routes in each direction.

For input, attach the Git repository holding the rebalancing code to the session, and attach the trip export with the Files API.

For output, tell the agent to run `git push` for the patch. The chart can leave in either of two ways: the agent uploads it somewhere itself, or the backend downloads the session's outputs through the Files API.